**A session was archived and my poll never noticed**

*Bug? I use `order_by=updated_at` on the Compliance API remote session list, Claude Enterprise.*

That is expected. A change of status doesn't advance `updated_at`, and neither does a deletion, so the activity poll reports neither.

There is one more gap. In rare cases a session's activity time is recorded late or not at all, and the poll misses that activity without returning any error.

List every session in the default order from time to time alongside the poll. Each entry carries its `status`, and deleted sessions are never returned. Fetching a transcript from the messages endpoint does not depend on the recorded activity time.